**Prerequisites for `telemetry.resource_attributes`**

The `telemetry.resource_attributes` key in the Claude apps gateway's `gateway.yaml` defines fixed OpenTelemetry labels for signed-in sessions, and it depends on two other keys. Sessions get the labels only if `telemetry.forward_to`, the list of collectors that the gateway relays telemetry to, and `listen.public_url`, the gateway's public URL, are both configured. There is also a version requirement: setting the key takes Claude Code v2.1.281 or later on every gateway replica.